**Measuring the starting point before changing a Claude-powered app**

Improvement on an eval can only be reported relative to where the app began, so the `/claude-api hillclimb` workflow scores the app before any edit is made. That first run leaves the code untouched, covers every case in the eval set rather than a subset, and repeats each prompt as many times as the rep count chosen for the project. Its outcome is stored under `baseline/` and also written into `_state.json`. This run is called the baseline.